**I've run analytics for online shops for years, and before I try GA4 Audit by Markifact I'd like to know its scope. I'm assuming it goes past basic configuration and looks at ecommerce and events too. Is that right?**

Yes, both are included. GA4 Audit by Markifact, a Claude marketplace plugin for auditing a Google Analytics 4 (GA4) property, spreads its 58 checks over ten areas named in its listing. Settings, retention, attribution and data streams come first in that description. The listing then names traffic quality, events, key events, ecommerce, integrations and personal data in URLs. Events and key events appear as separate items, and ecommerce is named in its own right. Whichever area a check belongs to, the plugin scores it Pass, Evaluate or Fail.